**`/analytics/usage` and `/analytics/cost`: reasons for a Claude Enterprise organization to adopt them**

`/analytics/usage` and `/analytics/cost` make up the beta Usage and Cost Analytics API. Compared with the legacy Claude Enterprise report endpoints, they give:

* all groups in each time bucket, with no top-100 cutoff
* `actor` or `actor_type` grouping combined with other dimensions, for usage and for cost
* rows ranked by a chosen metric over the full range, or ordered by time bucket
* a single integration shared with Claude Console organizations
* usage and cost by claude.ai project and project tag, where the organization has access to project tags

Wanting any one of these is reason enough to migrate.